A bakery's ordering bot, written in Go, pulls arguments out of Claude's function requests with string splitting, and it breaks whenever a product name contains a comma.

The Anthropic Go SDK exposes those arguments as raw JSON, so they can be decoded properly. Each request arrives in the Claude API response as an `anthropic.ToolUseBlock`. The code switches on the tool's name, unmarshals `variant.JSON.Input.Raw()` into a struct, runs the function, marshals the answer and wraps it with the block's ID:

```go
for _, block := range message.Content {
	switch variant := block.AsAny().(type) {
	case anthropic.ToolUseBlock:
		var response interface{}
		switch block.Name {
		case "get_price":
			var input struct {
				Item string `json:"item"`
			}
			err := json.Unmarshal([]byte(variant.JSON.Input.Raw()), &input)
			if err != nil {
				panic(err)
			}
			response = GetPrice(input.Item)
		}
		b, err := json.Marshal(response)
		if err != nil {
			panic(err)
		}
		toolResults = append(toolResults, anthropic.NewToolResultBlock(block.ID, string(b), false))
	}
}
```

`GetPrice` is the bakery's own function, and `toolResults` is a `[]anthropic.ContentBlockParamUnion` that goes back in a user message.